**Handover note for the new owner of our Claude Fable 5.1 agent harness**

The harness is the code that builds each Claude API request from the stored conversation. One rule governs it: history only grows at the end.

The reason is the prefix check. Claude Fable 5.1 returns thinking blocks, which hold its reasoning, inside assistant turns. When we send such a block back, the API passes it only while the system prompt, the tool list, and each message that came before it are the same as they were. Store assistant turns untouched, thinking blocks and all, and never revise an earlier turn between two requests.

Reject any change that does one of the following: adds a reminder for one turn and strips it out on the next, swaps older turns for a summary where they stand, or rewrites the system prompt partway through a session. All three fail the check, and all three invalidate the prompt cache from the altered position onward.

To confirm the rule still holds, record the exact request bodies from a few ordinary turns and run them through this Python helper. Each request should equal its predecessor up to the turns added since.

```python
def first_edit(captured):
    for n, (old, new) in enumerate(zip(captured, captured[1:]), start=1):
        for field in ("system", "tools"):
            if old.get(field) != new.get(field):
                return f"request {n}: {field} changed"
        for i, message in enumerate(old["messages"]):
            if i >= len(new["messages"]) or new["messages"][i] != message:
                return f"request {n}: message {i} changed or missing"
    return None
```

A result of `None` means the captured session was append-only.